A nightly health check at a travel-booking company sends every stored agent credential for validation. Since the team added a new kind of credential for its itinerary agent, the job reports a `400` error for that one.

The new entry is a `wag` credential, used by workload authorization grants (beta) in self-hosted Claude Managed Agents so that the server obtains an OAuth token per agent. The validation endpoint for OAuth credentials can't test a `wag` credential, and it returns `400` for one. The error is therefore expected for this type.

The job should skip credentials of type `wag`. Grants are tested with sessions instead. The first test starts a session with only that vault, asks for an MCP tool, and looks for an `agent.mcp_tool_result` event with the tool's answer. Tests with no vault, an unknown agent and a forbidden scope follow.